**A final streamed message with half-finished tool input**

The last block in a stream helper's final message can be a `tool_use` block with an incomplete `input`. Similarly, a response that has no `text` block in `content` leaves `parsed_output` as `null` (`None` in Python). Both results come from the Claude Python and TypeScript SDK helpers when structured output fails to match its schema, so look at the stop reason before reading the parsed value. On models later than Claude 5.5, the value to watch for is `schema_enforcement_failed`.